**`claude plugin update` and an unchanged `version`**

`claude plugin update` is the shell command that users run to update a Claude Code plugin, and it delivers nothing new if the author set `version` in `plugin.json` and then pushed commits without changing it. Users who added the author's marketplace (the JSON catalog listing the plugin) from its repository keep the old copy. For them the command prints this, with the plugin's name in place of `<name>` and a `version` of 1.0.0:

```text
<name> is already at the latest version (1.0.0).
```